**Administrative data on the Claude Platform: training, plugins, and product reporting**

Three changes from December 2026 affect what an administrator's scripts can read and how the results should be interpreted.

The first concerns Claude Academy, which offers courses to members. A Claude Enterprise organization can ask the Admin API which members took which courses and who completed them. The request is authorized with an Enterprise Admin API key carrying the `read:academy` scope. Organizations that have HIPAA readiness enabled can't use this endpoint.

The second concerns organization-owned plugins that are updated by syncing from Git. An update can now wait for its content scan, and members keep the version they already have in the meantime. The newest version of a plugin and the served version, the one members actually have, can therefore differ. Code that calls the Plugins API and assumes the two are the same needs updating. The rollout is gradual, so an organization may not see the behavior yet.

The third concerns the product under which usage is counted. For Claude Enterprise organizations, some use of the Claude Science plugin now falls under `science` where it used to fall under `chat`, `cowork`, or `chat_cowork_unified`. The new attribution applies to the Usage and Cost Analytics API and to the usage and cost reports of the Claude Enterprise Analytics API. Earlier usage stays under its original product. A product filter that names any of the three older values should gain `science`, and that value also takes in the Claude Science app.